**Choosing `using` lines for beta Claude calls in C#**

A file that calls `client.Beta.Messages.*` is safest with a single models import, the beta one. The reason is a name overlap in Anthropic C# SDK 13.1.0: some beta types have no `Beta` prefix, so their names match those of non-beta types. `MessageCreateParams`, for example, exists in `Anthropic.Models.Messages` and in `Anthropic.Models.Beta.Messages`. With both namespaces imported, the compiler cannot tell which type is meant and reports error CS0104.

```csharp
using Anthropic.Models.Beta.Messages;   // the only Messages namespace imported

var betaParams = new MessageCreateParams
{
    Model = "claude-opus-5-6",
    MaxTokens = 16000,
    Messages = messages,
};
```